# A note for your first week on call: the Compliance API integration

Welcome to the rotation. These are the alerts from our Anthropic Compliance API jobs that I misjudged when I started.

When a role or group lookup logs a 404 `not_found_error`, the message won't help you find the record. It says only `Role not found.` or `Group not found.`, so take the `role_id` or `group_id` from the request path. The organization message does name the `org_uuid`. In all three cases the ID either doesn't exist or has left the tree our key can read: roles and groups get deleted, and organizations get unlinked from the parent tree. Compare the ID with the matching list endpoint, then look through recent organization, role or group activities in the Activity Feed.

When a job is refused by the shared limit, you'll see HTTP 429 with `error.type` `rate_limit_error`. Wait for the seconds in `retry-after`. I once computed the wait from the RFC 3339 timestamp in `anthropic-ratelimit-requests-reset`, and that can come up short: a response 23 seconds before its reset can say `retry-after: 25`, because the value might include a safety margin. If we outgrow 600 requests per minute, the request for more goes to our Anthropic representative.

When a project delete returns a 409 about "sessions attached to it that this API cannot delete", rerunning the job gets the same answer until the cause is gone. This applies to projects in the new projects experience. If a thread is connected to the owner's computer, ask the owner to disconnect the computer from it in Claude, resolve it, or delete it, and then resend. The owner can usually delete the project in Claude instead, which can also leave sessions. Should neither work, escalate to the representative with the `request-id` response header.